Twenty nearly identical return addresses, one for each port it might grab, are registered for a telescope-control desktop app that logs astronomers in with Claude. The developer keeps adding more.

A single entry covers them. Signing in with Claude (in beta) lets a desktop or CLI app of either client type receive the callback on `localhost`, `127.0.0.1`, or `[::1]`. Registering a redirect URI with an asterisk as the port accepts any port:

```
http://localhost:*/callback
```

The asterisk is for registration only. In each authorization request, `redirect_uri` must carry the port that the app is really listening on. If the telescope app opens port 49152 tonight, it sends:

```
http://localhost:49152/callback
```